`SDK_LiveTranscription_OperationType_Complete` is the operation type that the Zoom plugin's Windows Meeting SDK captions example requires before it reads live transcription text. Both `onOriginalLanguageMsgReceived`, which receives untranslated messages, and `onLiveTranscriptionMsgInfoReceived`, which receives translated transcription messages, compare `messageInfo->GetMessageOperationType()` with this value. Partial or streaming messages fail the check and are left unprocessed. The original-language handler begins its check like this:

```cpp
// Only process complete messages (not partial/streaming)
if (messageInfo->GetMessageOperationType() == SDK_LiveTranscription_OperationType_Complete) {
    const zchar_t* content = messageInfo->GetMessageContent();
}
```